No request can create a Managed Agents agent on Amazon Bedrock that is stored without a role. An agent stored that way is the sole situation in which the Anthropic Terraform provider's `anthropic_beta_bedrock_agent` data source gives null for `execution_identity`, the attribute naming the IAM role available to a session whose create-session request specifies none.

```hcl
data "anthropic_beta_bedrock_agent" "lookup" {
  agent_id = "<agent ID>"
}

output "stored_without_role" {
  value = data.anthropic_beta_bedrock_agent.lookup.execution_identity == null
}
```